**Q: While evaluating Enterprise Frontier Safeguards, I got stuck on one line of our vendor questionnaire: "Does the vendor train models on customer data?" What's the accurate answer for Anthropic?**

Write this: Anthropic does not train Claude models on enterprise data without explicit permission. Keep the last three words in your answer, because they are the condition. Unless explicit permission has been given, enterprise data isn't used to train Claude models.

Treat training as its own line item, apart from retention. Enterprise Frontier Safeguards (EFS), which is in beta, addresses retention: it is Zero Data Retention for eligible organizations, so Anthropic doesn't retain prompts and responses. The questionnaire line asks about training, and the sentence above is the one that answers it.